`OutputConfig.Effort` holds the effort constants of the Claude API Java SDK, and any of them can be the argument to `.effort(...)` on `OutputConfig.builder()`. The complete list has five entries:

- `OutputConfig.Effort.LOW`
- `OutputConfig.Effort.MEDIUM`
- `OutputConfig.Effort.HIGH`
- `OutputConfig.Effort.XHIGH`
- `OutputConfig.Effort.MAX`

The finished `OutputConfig` is attached to a request with `.outputConfig(...)` on `MessageCreateParams.Builder`.

```java
OutputConfig.builder().effort(OutputConfig.Effort.HIGH).build()
```